# Briefing: Chatbase and Claude

**What it is.** Chatbase is a customer support platform driven by AI. It uses Claude to help businesses give instant, personalized support over web chat, WhatsApp, Slack and Instagram. Customer service teams use it to automate routine inquiries while keeping their brand voice and professional standards.

**Where it came from.** The product started as a document chat interface. Enterprise customers pushed for more sophisticated features, and Chatbase grew into a platform that automates support across multiple channels.

**Who uses it.** Anthropic's Claude Platform case study on Chatbase describes a customer base of both B2B (business-to-business) and B2C (business-to-consumer) companies, ranging from startups to enterprises like PWC. Support is provided in multiple languages and regions. The case study placed 60-70% of Chatbase's customers in the US and Canada and reported a growing presence in Brazil.

**The headline result.** According to the same case study, user adoption of Chatbase tripled after the company integrated Claude.

**What it offers beyond answering questions.** Chatbase pairs automation with analytics. A support manager can notice a trend, such as several customers having trouble with one specific integration, and then drill down into the relevant tickets to understand the root cause. Anthropic's case study says two other groups also benefit from these analytics:

- Product teams use them to identify opportunities for improvement.
- Executives use them to make data-driven decisions about customer experience.